With testing done, an incident coordinator named Jun asks which scheduled jobs his channel will get and which should come first.

Phase 4 (Install) of the `oncall-setup` skill in Anthropic's oncall-kit turns things on narrowest first. Claude generates routine messages, the text a human pastes into Slack to set up standing work, from `templates/routines.md`. It fills in real channel names, cadences and bindings from `STACK.md`, the file mapping capabilities to connected tools. The order is fixed. Handoff, which is read-only, comes first. The morning sitrep, also read-only, follows if the team chose it. Alert investigation, which posts diagnoses, is third. Weather comes last; it is opt-in and event-gated, and is included only if chosen in block 8 of the Phase 2 interview. If Jun's team skipped both optional ones, he gets two messages.